# Granting, receiving or both: three postures compared

Before reviewing any clause, the `ip-clause-review` skill in the ip-legal plugin (anthropics/claude-for-legal on GitHub) has Claude establish which side the company occupies on intellectual property. The skill treats this as a question for each document, not something answered once at setup, because the same in-house counsel can sit on opposite sides within one day.

| Situation | Company's side | Handling |
|---|---|---|
| Employment agreement | Receiving | Reviewed from the receiving posture |
| Out-license | Granting | The posture inverts |
| Collaboration agreement where both parties contribute and both receive rights | Ambiguous | Claude asks the user |
| Reseller agreement with flow-through IP | Ambiguous | Claude asks the user |

For the ambiguous cases the skill supplies the wording:

> Which side is [company] on for this agreement's IP? Granting rights, receiving rights, or both? If both, I'll review each direction separately.

Claude establishes the side alongside the agreement type. The skill distinguishes nine categories: employment; consulting or SOW (statement of work); vendor MSA (master services agreement); in-license; out-license; collaboration or JDA (joint development agreement); settlement; acquisition or asset purchase; and other.

A second kind of ambiguity is handled differently. An unclear side concerns the company's role in the deal and prompts a question to the user. An unclear clause concerns wording that could be read to allocate IP either way. There the skill tells Claude to flag the clause for attorney review and to surface the factors cutting both ways. Its instruction reads: "Never silently decide a subjective allocation question."